An admin registering a lab-notebook summarizer in the Claude Console wants research groups to be charged for their own Claude usage. She isn't sure which part of the creation form actually grants that permission.

For Linked billing (beta), the setting is under **What the app can do**. She makes sure that **Bill and link to organizations** is selected. That option gives the OAuth app, the product's registration with Anthropic, the `billing:attribution` scope, which is what lets it bill customers.

A legal step follows on the form. She selects the checkbox **I accept Linked Billing Terms on behalf of** her organization and clicks **Continue**. Those terms are the Linked Billing Beta Terms, at https://www.anthropic.com/legal/linked-billing-terms. Since she accepts for the whole organization, she can read them there before selecting the checkbox.